**I'm writing the backup exclusion list for our fleet, and we run Claude Desktop on third-party (3P). Is there anything in the app's data folder that I really shouldn't be copying?**

Yes, the crash material. When Claude Desktop on third-party (3P) crashes, it can write a crash dump into one of three folders in its application-data directory. A dump isn't encrypted, and it can contain conversation text or a credential. A fourth folder, `sentry/queue/`, holds crash reports that haven't been sent.

Leave these four paths, relative to the application-data directory, out of your backups:

```text
Crashpad/
Crashpad-local/
Crashpad-log/
sentry/queue/
```

The first three folders are the ones where dumps are written.